**JWKS reachability check**

The JWKS reachability check is the last troubleshooting step for a failed Workload Identity Federation exchange on Claude Platform. A JWKS is the issuer's set of public signing keys, and the test depends on the issuer's `jwks` mode. For `discovery`, fetch `<jwks.discovery_base or issuer_url>/.well-known/openid-configuration` over public HTTPS on port 443 and confirm that `jwks_uri` resolves. For `explicit_url`, request the JWKS URL directly. For `inline`, confirm that the issuer's signing key has not rotated since the keys were registered.